**Q: Something broke in the Claude Agent SDK Excel Demo. Should I send everything to Anthropic Support? And what's the license?**

Where you go depends on the kind of problem. Issues with the Excel Demo itself belong in GitHub Issues at github.com/anthropics/sdk-demos/issues. Anthropic Support, at support.anthropic.com, is the place for API questions. For issues related to the Claude Agent SDK, Anthropic points you to the SDK documentation.

As for licensing, the Excel Demo is released under the MIT license as sample code for demonstration purposes, and the application is provided as-is. It is also intended for local development only, so it should not be deployed to production or used at scale.